A plugin skill in Claude Cowork, such as the Finance plugin's /journal-entry, is a starting point. It can be customized with a team's practices, or finished work can be saved as a new skill:

```
Make what we've done in this task so far into a skill, or edit the /journal-entry skill with my feedback.
```

A customized contract-to-ledger skill carries the field list, the policy memo and the definition of a standard deal. Once it is shared, every revenue accountant runs the same extraction and exceptions collect in one list.